**I keep seeing IDs that start with `vlt_` around Claude Managed Agents. What are they, and where do they go?**

Those are vault IDs, and they are how credentials reach a session. A vault supplies MCP credentials that refresh automatically, and `environment_variable` secrets that are substituted at egress. You pass the IDs in the optional `vault_ids` array when creating the session. In TypeScript, where `vaultId` holds a `vlt_` ID:

```ts
const session = await client.beta.sessions.create({
  agent: agent.id,
  environment_id: environmentId,
  vault_ids: [vaultId],
});
```

Creation is the only opportunity to set the field. An update request that sets `vault_ids` is rejected, so list every vault the session needs in the create call.